Snow reports for a ski resort's app come from two Claude API clients in one C# service. One answers skiers' questions, and the developer wants detailed traces of it. The other rewrites lift-status blurbs every few minutes, and its records clutter the view.

Both wishes are met by one property. In the Anthropic C# SDK, `AnthropicClient.OpenTelemetry` holds a client's tracing settings. Give it a settings object to adjust how spans (the trace records of SDK calls) are produced, for example through `Traces.ContentMode`. Give it `false` to switch spans off for that client only.

```csharp
using Anthropic;
using Anthropic.Core;   // OpenTelemetryContentMode

AnthropicClient client = new()
{
    OpenTelemetry = new() { Traces = new() { ContentMode = OpenTelemetryContentMode.Content } },
};

AnthropicClient quietClient = new() { OpenTelemetry = false };
```

Skiers' questions go through `client`, which records content, and the lift blurbs go through `quietClient`.